Deterministic results that can be traced back to their source are what DrugBank's Claude marketplace listing says its product delivers. The listing attributes this to a single, deeply connected knowledge graph that joins scientific and commercial data and rests on decades of continuous curation. The product described this way is Biopharma OS, which reaches Claude users through the DrugBank plugin.